**Plan sections filled in by the single-agent-loop-kit audit**

In Anthropic's single-agent-loop-kit, the audit step has Claude fill in six sections of `single-loop/PLAN.md`:

- **Verdicts**: one line per agent, with the reason and the evidence.
- **Glue**: the code that goes away as subagents fold into the main agent.
- **Prompt notes**: what reading the prompts turned up.
- **Worklist**: the ordered changes, as checkboxes.
- **Open questions for owners**: matters for owners to answer.
- **Left as it is, and why**: the `keep` rows, meaning subagents whose full handoff stays.